An engineer at a property management firm wants an automated attendee to enter the monthly owners' meeting on Zoom, and to stop with a clear failure if it lacks what it needs.

The C++ example in the Zoom plugin's Meeting SDK Bot (Linux) guide calls `joinMeetingWithRetry` with four arguments: the meeting number, the meeting password, an OBF token (which lets the bot join "on behalf of" a user) and a display name for the bot. The program aborts with exit code 1 if the meeting info or OBF token fetched from the REST API is empty, and again if the join fails.

```cpp
if (meetingInfo.empty() || obfToken.empty()) {
    cerr << "ABORT: Failed to get meeting info or OBF token" << endl;
    return 1;
}

MeetingBot bot(config);
bool joined = bot.joinMeetingWithRetry(
    meetingInfo.number,
    meetingInfo.password,
    obfToken,
    "Transcription Bot"
);

if (!joined) {
    cerr << "ABORT: Failed to join meeting" << endl;
    return 1;
}
```